A settings file is the fallback when the Claude Code debug log keeps showing `settings.read: refused to the engine` even after every other mod has been turned off. That line means Claude Code discarded the values from all `settings.read` hooks, but values in a settings file still apply while it appears. Take the keys your mod's `settings.read` hook returns and set them in a settings file.